# Should This Plugin Be Deleted? A Decision Guide for the Claude Platform's Plugins API

In the beta organization Plugins API, `DELETE /v1/organizations/plugins/{plugin_id}` is permanent. It removes the Plugin together with every version it holds, with the same result as an administrator deleting it in claude.ai. These questions help before a cleanup job makes that call.

**Is the only reason that your pipeline did not create it?** Then leave it alone. The Delete Plugin documentation warns against deleting on that ground, because a member or an administrator might have added the Plugin in claude.ai.

**Where did the ID come from?** `GET /v1/organizations/plugins` returns the Plugins created under the organization, newest first, and covers members' personal plugin marketplaces as well as the organization's own. An unfamiliar entry may therefore be a member's. `GET /v1/organizations/plugins/{plugin_id}` retrieves that Plugin for a closer look.

**Does a member own it?** Delete Plugin accepts Plugins that belong to the organization or to a member, even one who has since left the organization, so member ownership does not put a Plugin out of its reach.

**Has it been shared?** For a member-owned Plugin, `GET /v1/organizations/plugins/{plugin_id}/shares` shows the shares its owner has given, starting with the most recently granted. The recipient of a share is every member of the organization, an RBAC Group, or a single member.

**Do you want a copy first?** `GET /v1/organizations/plugins/{plugin_id}/versions/{version}/content` returns one version's `.zip` archive exactly as stored. When the Plugin comes from a member's personal plugin marketplace, the download can be recorded on the Compliance API activity feed.